**Q: I set `target: files` expecting my regex to search everything in the workspace, but it never finds text that I know is in the output file. Bug?**

That's expected behavior. In a Claude Code plugin eval (v2.1.269 or later), the `files` value for a grader's `target` or `focus` is a list of paths, one per line, covering the files Claude created during the run. File contents aren't part of it. The list also omits files that a scaffold script created before the run and files that Claude only modified.

Use `files` to check which paths appeared, as below. To search the text of a file, switch to `{ source: file, path: <path> }`.

```markdown
---
type: regex
target: files
pattern: 'report\.md'
---
```